# Code review: "Turn off /ship and /steward in managed settings"

An administrator proposed this change to an organization's Claude Code managed settings. The aim was to disable `/ship`, which opens and reviews a pull request and then watches it for checks and comments, and `/steward`, which skips the review on an open pull request.

```json
{
  "skillOverrides": {
    "ship": "off",
    "steward": "off"
  }
}
```

**Reviewer, on the `"ship"` line:** This key is the command's name, and the override needs the skill's name. `/ship` is backed by a skill called `ship-local`. The `steward` line is right. Please change the block to:

```json
{
  "skillOverrides": {
    "ship-local": "off",
    "steward": "off"
  }
}
```

**Author:** Fixed. Is there an option that doesn't depend on remembering the skill name?

**Reviewer:** There's an environment variable. With `CLAUDE_CODE_DISABLE_SHIP` set to `1`, the commands are turned off, and you can set it under `env` in these same managed settings.

**Author:** The platform team asked for something narrower. They mainly object to `/ship` pushing branches by itself.

**Reviewer:** A deny rule covers that. Put `Bash(git push *)` in managed settings as a deny rule, and `/ship` leaves those steps to the developer. Tell the team about the second effect: no watch starts under that rule, so Claude won't keep working on the pull request's failing checks and comments. Make sure that the rule denies. If it only asks, `/ship` can still commit and push without showing that prompt.

**Author:** The original request was to remove both commands, so I'll keep the corrected `skillOverrides` block.

**Reviewer:** Approved.